**Asking Code Simplifier for a review**

Code Simplifier, the code-refining agent in the Claude plugin marketplace, accepts direct requests in addition to working proactively on recently modified code. A user can ask it to review specific files or particular code sections. Its listing offers two sample prompts:

```
simplify this component
```

```
refine the recently changed functions for clarity
```

The first sample targets a single component, and the second targets the functions that were changed recently.